**Keeping `ncr.md` stable**

To keep the handoff between two skills stable, the claude-for-manufacturing plugin (Anthropic's claude-plugins-official repository) does not put register-only fields into its nonconformance report contract, `ncr.md`. A register displays only a few NCR fields and also needs fields of its own. Those requirements live in a second file, which copies the handful of displayed NCR fields and adds the register-specific ones. That second file is the quality register record contract, `quality-register-record.md`.